An online auction house is choosing a language for a bidding-help chat, and the lead developer worries that long-conversation support might be richer in one Claude SDK than in another.

For message threads, the beta Messages API feature that keeps a conversation server-side so that requests stay small, the SDK helper behaves the same in Python, TypeScript, C#, Go, Java, PHP and Ruby. What varies is spelling, such as Ruby's `send_message` or Go's `NewThread`. Beyond sending turns, the helper offers `append`, `update`, `fork` and `params`, and it supports streaming a turn, running a tool runner on the thread, and structured output.

Versions are the thing to check. The helper starts at Python 2.2.0, TypeScript 1.2.0, C# 13.2.0, Go v2.2.0, Java 3.2.0, PHP 1.2.0 and Ruby 2.2.0. Rust is the exception: its SDK has the `thread` request parameter but no helper, so Rust code keeps the history and replays it itself.